# Design note: running Access Transparency checks across Claude platforms

Access Transparency records views of an organization's data by Anthropic personnel and delivers them as `anthropic_access` events in the Compliance API Activity Feed. A process built on it has to settle four points.

**Keep the Compliance API on.** Reading events requires it. Switching it off loses no Access Transparency events, because Anthropic continues to record them for reading after re-enablement. The loss falls on the organization's other activity, which isn't captured while the API is off and is unrecoverable.

**Provision credentials by platform.** Outside Claude Platform on AWS, set up the Compliance API and create a Compliance Access Key or an Admin API key able to read the Activity Feed. On Claude Platform on AWS, whoever enables the API uses the **Compliance API** toggle at platform.claude.com/data-controls/compliance in the Claude Console. That IAM principal needs `aws-external-anthropic:UpdateComplianceSettings` on `Resource: "*"`, an action included in `AnthropicFullAccess`.

**Track which AWS workspaces are recorded.** On Claude Platform on AWS, Access Transparency activates per workspace, either when Enterprise Frontier Safeguards is turned on for it or when a customer-managed key is attached.

**Handle results according to what they cover.** For each event, look up its reason in the reason codes, and use the transparency log to verify the event. For customer-owned storage on Claude Platform, no Access Transparency record currently exists, so silence in the feed is not evidence about that data. With an Amazon S3 bucket, Anthropic's calls are found in AWS CloudTrail in the organization's AWS account.